**Counting running time in a session's cost**

By default, the time a session runs is priced at `"0"` on a self-hosted Claude Managed Agents server. An operator who wants session budgets to reflect running time can enter an hourly rate in US dollars, which then feeds the server's cost calculation for the session. The rate belongs in `pricing.session_runtime_per_hour`, quoted in the settings file, and the matching environment variable is `CMA_PRICING__SESSION_RUNTIME_PER_HOUR`.